A Claude for Teachers organization, set up by a US K-12 school or district, gives staff the full Enterprise product at no cost. That covers Claude on web, desktop, and mobile, along with Claude Code, Cowork, and Claude Design. Each staff member has the same usage allowance as an individual Claude for Teachers account. Admins decide which features, models, and connectors are enabled.